For USD cost across a date range, split out by dimension, the Claude API provides `GET /v1/organizations/analytics/cost`, named Get Cost By Dimension. The matching view of token consumption over a date range, also split by dimension, comes from `GET /v1/organizations/analytics/usage`. The beta reference calls that one Get Token Usage By Dimension.